**Q: Salary data is touchy stuff. Does the HR plugin's /comp-analysis skill say anything about how to handle it?**

It does, in the last of its three tips, which is titled "Keep data confidential". The text reads: "Comp data is sensitive. Results stay in your conversation." The tip has two parts. One is advice to users, who are told to keep compensation data confidential because it is sensitive. The other is the skill's own statement that the results of an analysis stay in the user's conversation. The /comp-analysis skill belongs to the HR plugin in Anthropic's GitHub repository anthropics/knowledge-work-plugins.